A developer who wants to look up API rate limits for Claude can find them in Anthropic's console, which may be called "Claude Console" or "Developer Console". Each of those names appeared in one of two evaluation answers recorded in the Claude Cookbook guide "Retrieval augmented generation", dated July 2, 2024. Under either name, the limits are displayed in a tab called Rate Limits.